Three people on a small real-estate team want different things from the same listing pages. The copywriter wants readable text, the designer wants to see how each page looks, and the developer wants price and square footage in fixed fields he can load into a database.

The Firecrawl plugin for Claude Code can serve all three, because it returns results in five forms: markdown, HTML, screenshots, links, or structured data matching a custom schema. A schema here is a layout of fields that the user defines. Markdown fits the copywriter, and screenshots fit the designer. The developer can ask for structured data matching a schema with the fields he needs. HTML and links remain available for anyone who wants a page's markup or the addresses it points to.